The founder of a drug startup has a full 12-section protocol on screen and asks what stands between it and enrolling the first participant. The completion summary of Anthropic's clinical-trial-protocol skill (healthcare plugin, anthropics/healthcare) calls the output "a DRAFT protocol for planning and discussion purposes ONLY" and lists eight items required before study initiation. They are biostatistician review and sample size validation; clinical expert review of study design and endpoints; an FDA Pre-Submission meeting or IND/IDE feedback (IND being the drug pathway, IDE the device pathway); IRB (institutional review board) review and approval; sponsor completion of all [TBD] items; legal and regulatory review; site investigator review; and finalization of the data safety monitoring plan. Each appears as an unticked checkbox.